**Image dimensions for Claude uploads**

The image dimension limit for Claude chat uploads is 8000x8000 pixels. That figure is the upper bound. There's also a recommendation at the lower end: for the best results, use images that are 1000x1000 pixels or larger, and avoid small or low-resolution images where possible. The 1000x1000 figure is a tip for quality, while 8000x8000 is the maximum allowed in a chat.